**Q: I'm porting my Claude skill version upload to Microsoft Foundry. I can keep my `Authorization: Bearer` header and only swap the hostname, correct?**

No, both the authentication header and the path differ. On Microsoft Foundry, the beta Create Skill Version request authenticates with `api-key: $ANTHROPIC_FOUNDRY_API_KEY` in place of an `Authorization: Bearer` header. The host starts with your Foundry resource name, and the path gains an `/anthropic` prefix before `/v1/skills`:

```bash
curl https://$ANTHROPIC_FOUNDRY_RESOURCE.services.ai.azure.com/anthropic/v1/skills/$SKILL_ID/versions \
    -H 'Content-Type: multipart/form-data' \
    -H 'anthropic-version: 2026-10-21' \
    -H "api-key: $ANTHROPIC_FOUNDRY_API_KEY" \
    -F 'files[]=@/path/to/file'
```

You can keep the rest as it is on `api.anthropic.com`: the `anthropic-version: 2026-10-21` header and the multipart form-data upload through `files[]`, with all files in one top-level directory that has SKILL.md at its root.